Guessing renamed permissions from test failures is how a developer at a stadium operations company has spent her morning. Her own authorization service, or policy engine, controls access to self-hosted Claude Managed Agents in place of the built-in roles, and release 0.20.0 renames some actions and splits others.

She doesn't need to guess. A table of the new action names is in the documentation inside the new archive, and searching it for `authorizer@v1` finds the table. She adds those names to her service's rules and grants before upgrading the servers.

This is an addition, not a replacement. The old action names stay in the rules for as long as she might roll back, because the old release still uses them. The new names are needed because a rule that denies an old name doesn't deny the new one, so access could silently widen without them.